**Q: We run a gateway that resells Claude API access to companies. Can I skip `access_type` when creating their user profiles?**

Not for those customers. When `access_type` is omitted, a user profile (Anthropic's per-customer record for attributing traffic) gets `application`, the value meant for an end customer who uses your product. A company that buys API access from you, for instance through your gateway, needs `passthrough`, and since that isn't the default you must send it yourself. With the Python SDK:

```python
import anthropic

client = anthropic.Anthropic()

profile = client.user_profiles.create(
    access_type="passthrough",
    external_user_details={"reference_id": "cust-8f2a1c", "country": "US"},
)
```

For customers who use your product, leaving the field out gives the right result.